**Q: What sections belong in the integrated plan that Skill 8 of the scientific-problem-selection skill has you write?**

Phase 4 of Skill 8 (Integration and Synthesis), in the Bio-Research plugin, calls for an integration document with five sections. It opens with the Problem Selection Rationale. Risk Management holds the assumption analysis table, go/no-go experiments, a timeline with checkpoints and mitigation strategies. Execution Strategy covers fixed vs. floating parameters, decision tree navigation, adversity response protocols and a project ensemble, meaning alternative paths. The Communication Plan comes fourth. Career Alignment closes the document with how the project fits your trajectory, the skills you'll develop, the network you'll build and next steps afterward.